**Offline access** is the app setting that must be on before Claude Platform Linked billing (beta) issues a refresh token, the token that obtains new access tokens for a customer. The customer must also approve `billing:attribution offline_access`. If a customer's approval left out `offline_access`, have them approve again to get a refresh token. The new approval replaces their connection, the record tying their Claude organization to one of your user profiles, and no unlink is involved.